**How to build a first custom skill for Claude**

A skill extends Claude with specialized knowledge or a workflow, and a custom skill is one that you create and upload to teach Claude your own way of working. Skills are available on Free, Pro, Max, Ultra, Team, and Enterprise plans, and they require code execution to be enabled. On Team and Enterprise plans, an owner can turn off skill creation for users. Anthropic recommends four practices, arranged here as steps.

1. **Try the pre-built skills first.** Anthropic supplies skills for Excel spreadsheets, Word documents, PowerPoint presentations, and PDFs. With Code execution and file creation on, a request such as "Create a PowerPoint presentation about Q3 results" makes Claude use the PowerPoint skill automatically. Working with these shows how skills behave before you write one.

2. **Give each skill its own purpose.** If you want help with both brand guidelines and weekly reports, make two skills. Separate skills for different purposes are preferred over one skill that is meant to do everything.

3. **Write a clear, specific description.** The description tells Claude when to invoke the skill. "Helps with documents" says little. "Use when creating presentations that must follow our brand guidelines" names the situation.

4. **Test after uploading.** Run a few different prompts to confirm that the skill works as expected.

If Claude doesn't use the skill during testing, verify that it is toggled on in your skills list, check that the description explains when it should be used, and make sure the instructions are clear and well-structured. A more explicit request can also help, for example "Use my brand guidelines skill to create a presentation".